`CODE_OF_CONDUCT.md` holds the Code of Conduct for anthropics/claude-code-playground, a GitHub repository of Claude Code setups, skills and demos maintained by the Anthropic DevRel team. The repository's CONTRIBUTING.md links to it and sets its scope in one sentence: "Everyone taking part in this project is expected to follow the Code of Conduct." The expectation is addressed to everyone, with no group singled out.